`--use-anthropic-git-proxy` requires `--capacity 1` on a Claude Code self-hosted runner (self-hosted environments are in public beta on Team and Enterprise plans). The proxy URL is per-session and linked worktrees share origin, so a runner started with the Anthropic git proxy and a capacity above one fails to start. It prints a line like this, shown without its timestamp and prefix:

```text
[runner:fatal] --use-anthropic-git-proxy requires --capacity 1 (the proxy URL is per-session and linked worktrees share origin). Omit --use-anthropic-git-proxy or set --capacity 1.
```

Either drop the proxy flag or set the capacity to 1.